**Decision guide: where eval inputs for a Claude app should come from**

Eval inputs are the example requests that a runner sends through a Claude-powered application so that the outputs can be graded. Four sources are listed below in order of preference. Work down the list and stop at the first one that is both available and acceptable to the app's owner.

1. **Can you sample production transcripts or logs?** These have the highest fidelity. They might live in Datadog, a database, S3 or a logging endpoint. Before pulling anything, ask whether a retention policy will force the data to be deleted and whether it holds PII (personally identifiable information) that cannot sit in a repo.
2. **Do complaints collect somewhere?** Bug reports, support tickets and "this went wrong" examples are often the most valuable inputs, because each is a case that someone complained about. Ask whether a channel or tracker gathers them.
3. **Can the developer write some?** Ask for five to ten examples off the top of their head. People tend to recall what stands out to them, which differs from what happens most often, so these examples seed the set and should not be all of it.
4. **Is the codebase the only thing left?** Candidate inputs can be generated from the system prompt, the tool descriptions, and any docs or tests. This source has the lowest fidelity, and the app's owner should be told so.

The fourth route leans on the third. Synthesis should begin from a few real examples, because cases generated with nothing real behind them turn out simplistic. Correcting such a set later takes more of the developer's effort than writing cases would have taken.